# How to stop Claude Desktop usage reporting and delete what is stored

Usage analytics in the Enterprise Admin Console counts each user's Claude Desktop sessions and tokens in the Claude and Code tabs. It also records settings downloads, which are the occasions when Claude Code in a terminal, IDE, or script fetches your organization's settings. Stopping collection and deleting stored data are two separate actions on the same page.

**Stop collection**

1. Go to **Organization settings > Desktop 3P > Telemetry & updates**.
2. Turn off the **Report desktop usage to this organization** switch.

Each user's app stops reporting at its next configuration check, which happens every 10 minutes by default. Any counts that the app hasn't sent by then are discarded. Anthropic also stops recording Claude Code settings downloads.

After this step, the **Desktop usage** page hides the counts. They are not deleted: counts and download records that Anthropic has already stored remain stored.

**Delete stored data**

1. On the **Telemetry & updates** page, find **Stored usage data** and click **Delete** next to it.
2. Click **Delete usage data**.

This removes both the stored usage counts and the Claude Code settings download records. The request itself leaves a trace, because Anthropic keeps a record of it with three items: your organization's ID, the account ID of the administrator who made the request, and the time.

An administrator who wants collection ended and past data removed does both procedures.